**Minimum setup to get a declined Claude API call retried on a different model, without writing retry code?**

Two things go on the `beta/messages/create` request: the beta header `server-side-fallback-2026-07-01` and a `fallbacks` field. The feature is called server-side fallback, and it's in beta. Sending the header by itself has no effect, because a request that lacks `fallbacks` never moves to another model.

The field accepts the string `"default"`, which lets the API choose the model, or a list of models that you name:

```json
{"fallbacks": "default"}
```

Keep the trigger in mind when you test. The switch happens only when a safety classifier refuses the request, so this won't serve as a general retry for other kinds of failure.